A regional airline's crew-scheduling team has a Claude Enterprise organization. A new platform engineer brings a Python script from his previous job, which invites colleagues with `client.organization.invites.create` after exporting an access token. He asks whether it can be reused unchanged.

The answer depends on the organization type. The Admin API serves both Claude Console and Claude Enterprise organizations, but its member and invite examples are run with a setup meant for Claude Console: an access token in `ANTHROPIC_AUTH_TOKEN` and `ANTHROPIC_API_KEY` unset. A Claude Enterprise organization should instead follow the User management samples to invite people and to add, change, or remove members.

Roles differ too. Claude Console has five organization roles (`user`, `claude_code_user`, `developer`, `billing`, `admin`), while Claude Enterprise has a different set that includes owners and a primary owner.